**Decision Guide: Choosing Input, Lifetime and Cleanup for a Files API Upload in Java**

Each upload to the Claude Files API with the Anthropic Java SDK involves a few choices. This guide assumes SDK 2.56.0 or later and `client.files()` with no beta header.

**In what form is the content?** `FileUploadParams.builder().file(...)` handles three cases. Content on disk goes in as a path, for example `Paths.get("/path/to/doc.pdf")`. Content arriving as a stream goes in as an `InputStream`. Content already held in memory goes in as a `byte[]`.

**Does the file have a known useful life?** If so, set an expiry with `expiresInSeconds`. The clock starts at upload, and the value must be a whole number between 3,600 (1 hour) and 7,776,000 (90 days). A half-hour lifetime is below the range, and a six-month lifetime is above it. For a one-day job, supply the long `86400L`:

```java
client.files().upload(
    FileUploadParams.builder()
        .file(Paths.get("/path/to/doc.pdf"))
        .expiresInSeconds(86400L)
        .build());
```

**Will your code decide when it is finished with the file?** Then call `.delete(String fileId)` on `client.files()`. The same client also has `.list()`, `.download(String fileId)` and `.retrieveMetadata(String fileId)` for working with stored files.

**Are you counting on expiry to remove data?** Do not assume that it will. Expiry is not a guaranteed-deletion control, so setting `expiresInSeconds` gives no guarantee of deletion for data-handling purposes.